`{service}_{action}_{resource}` is the tool name format recommended by the best practices reference in Anthropic's mcp-builder skill (anthropics/skills repository). Names are written in snake_case, meaning lowercase words joined by underscores, and begin with the service as a prefix. The reference gives a reason for that prefix: an MCP server may be used alongside other MCP servers.

```
slack_send_message     instead of   send_message
github_create_issue    instead of   create_issue
```